If the rule for when a message may be processed were read off the very guards being tested, an absent guard would make its own requirement disappear. The earliest permitted state therefore comes from a section of the protocol's specification or from the code's declared intent, and the origin is noted. With neither available, the message type is marked unconstrained and no requirement is invented. The Early Reachability Audit in Anthropic's Claude Security plugin calls this record the required ordering.